**Is the compaction beta header needed once or on every call?**

*I set `compact-2026-09-04` on the Claude API call that asks for the summary. After that I'm only passing the result along, so I can drop the header, right?*

Keep it. On-demand compaction needs the `compact-2026-09-04` beta header in two places. The first is the compaction request itself, the one with `"compaction": {"type": "summarize"}`. The second is every later request that carries the `compaction` block, which is the signed summary that the API returned.

Because the block stays first in the history on each later request, this means the header accompanies all the ordinary turns that follow adoption of the summary. If your code sets betas per call, set this one in the path that sends normal conversation turns as well as in the compaction path.